**My frontend builds into a folder that isn't called dist/. In the riv2025-long-horizon-coding-agent-demo repo, I assume the preview deployment will pick it up anyway?**

Don't assume that. The template prompts/BUILD_PLAN_TEMPLATE.md in Anthropic's archived riv2025-long-horizon-coding-agent-demo repository warns that the deploy-preview.yml workflow looks for dist/ in workspace subdirectories. If your output directory is different, you should note it in the plan's top-level `<build_output>` section. That section asks for three things: the build command (for example "npm run build"), the output directory (for example "dist/"), and what the output should contain, such as index.html, JS bundles and assets.